# One agent, five requests: tracing the state of dynamic workflows

This trace follows a meeting-notes summarizer on Claude Managed Agents (beta). Dynamic workflows, controlled by the `workflows` setting of the `multiagent_20261001` type, let an agent start a run for work with many pieces. The table shows whether they are on after each request.

| # | Request | `workflows` sent | State afterwards |
|---|---|---|---|
| 1 | Create the agent with the `multiagent_20261001` type | left out | enabled |
| 2 | Update | `{"type": "disabled"}` | disabled |
| 3 | Update that edits the `system` prompt | left out | still disabled |
| 4 | Update | `null` | enabled |
| 5 | Update | `{"type": "disabled"}` | disabled |

Requests 1 and 3 both omit the key and produce opposite states. At creation, omission selects the default, which is enabled, and the same is true when an existing agent is switched to this type. On a later update to an agent with workflows disabled, omission keeps them off.

Request 4 shows that `null` and omission are different things in an update: `workflows: null` turned the feature back on. Had request 1 sent `null`, the outcome would also have been enabled, as it would on a switch to this type. No request turns workflows off by sending `null`.

The summarizer is a simple agent, and its owner asked to keep cost down. Each reason points to the value in request 5, because simple agents should run with workflows off and a request for low cost calls for `workflows: {"type": "disabled"}`.

Request 2 would have been unnecessary if request 1 had carried that value. The recommended habit is to state `workflows` explicitly in the configuration, including when the intended state matches the enabled default.